# Decision guide: one organization or several in Claude for Government

An organization in Claude for Government is a group of users who share seats and policies inside the agency's tenant, the top level of the deployment. An agency may run entirely as one organization, or it may create one for each bureau, office, or program. Work through these questions to choose.

**Must one group's usage never draw down another group's balance?**
If so, create more organizations and give them separate billing accounts. A billing account holds credits and seats, and every organization is linked to exactly one. Splitting into organizations does not separate balances by itself, because several organizations are allowed to share the same billing account. The balances stay apart when each organization has its own account.

**Does each bureau or program need its own usage reporting?**
That need is a reason to create separate organizations for those groups.

**Do parts of the agency need different product settings, seat tiers, or access rules?**
A seat tier decides which models a user can use and how much. Where these requirements differ across the agency, additional organizations are the way to reflect the difference.

**Is the answer to all three questions no?**
Running the whole agency as a single organization is then a valid arrangement.

**What about the work of setting up sign-in for each new organization?**
It should not weigh on the decision. All organizations in a tenant share the tenant's single sign-on connection. Identity is configured once, and an agency with ten organizations uses that one connection just as an agency with a single organization does.